Turning off telemetry and error reports from the Claude Science desktop app was done per device, since Organization settings offered no toggle for individual members or for the whole organization. Admins of managed devices had a choice. They could set an environment variable, `DO_NOT_TRACK`, to a value such as 1 where the app would read it at launch, or use MDM to deploy a config.toml with `disable_telemetry = true` placed before any square-bracket line. The desktop app has closed, and Claude Science is now in Claude.